**Q: So frustrating! Claude Code installed fine, login worked fine, and now every single request comes back 403 or "model not available". Should I reinstall?**

This error is about access rather than installation. Your account exists, but it does not have access to the model Claude Code is requesting. What to verify depends on your setup:

- With an Enterprise seat, confirm that the seat is active in your organization's admin settings.
- On Bedrock or Vertex, confirm that the specific Claude model is enabled in that region or project.

For a quick workaround, run `/model` in Claude Code and select a model you know you have access to.